**Q: Hi, first week administering Claude Tag. Is there a way to control which hosts Claude's sessions may send requests to, and to see the rules already in place?**

Bundle Domains do this. In the Claude Tag beta API, a Bundle is a set of grants attached to Slack channels or workspaces, and a Bundle Domain allows or blocks requests in the sessions that can use that Bundle.

```
POST /v1/organizations/claude_tag/bundles/{bundle_id}/domains
GET  /v1/organizations/claude_tag/bundles/{bundle_id}/domains
```

The `POST` is Create Bundle Domain. The `GET` is List Bundle Domains, which lists the hosts a Bundle allows or blocks, newest first by `created_at`. In an Anthropic-hosted environment, a Bundle Domain does not apply to Claude's fetch tool or to API requests and Git operations on GitHub.